A crossword publisher wrote a small script that copies its puzzle agent's used-word list out of the sandbox whenever a job completes or is stopped. With Claude Managed Agents in a self-hosted environment, that copying is already done by `EnvironmentWorker`, the Python, TypeScript or Go SDK worker that keeps memory stores (files persisted by Anthropic) in sync. At a normal session end it performs a final sync, flushes pending uploads for up to 30 s, and removes the store directories under `/mnt/memory/`. If the worker is cancelled mid-session, only the final sync is skipped: files the agent changed are still uploaded and the directories are still removed. The gap is a hard kill, after which no teardown runs. The publisher can drop the script once SIGTERM and SIGINT are wired to cancellation, which the application must do itself, and at least 30 s pass before any forced stop.